**When a Google Cloud session in Claude Code drops out of fast mode**

A Claude Code session on either Google Cloud provider, Claude Models on Google Cloud (Anthropic managed) or Agent Platform, can end up at standard speed after the user asked for fast mode, the lower-latency option with higher per-token pricing. Typing `/fast on` makes another attempt. One terminal message that signals this fallback names the model in use; with Opus 5.5 on the Anthropic-managed provider it reads `Using standard speed on Opus 5.5 · fast mode wasn't available`.